Priya runs operations for a small logistics company, and most of her day already happens in SQL. She wants her AI assistant to help her look up what exists in the company's cloud accounts and set up new resources, ideally in the language she knows best.

The StackQL MCP Server, a plugin listed in the Claude marketplace, addresses this kind of need. Its listing describes it as a "SQL-native query and provisioning engine for cloud infrastructure." That description covers both halves of Priya's goal: querying cloud infrastructure and provisioning it, with SQL as the native language for the work.

According to the listing, the engine is served over MCP, and the command that serves it is:

```
stackql mcp
```

To get started, Priya opens the plugin's marketplace page, which has an "Add to Claude" button that opens in a new tab.